Writing unit tests for a Slack administration bot, Lucas needs a realistic fake reply for the moment his code removes a Claude Tag Bundle from a channel. So far he has been mocking an empty body.

The real endpoint is Detach Bundle, a beta Claude API organization call: `DELETE /v1/organizations/claude_tag/bundles/{bundle_id}/targets/{target_id}`. When it succeeds, it returns HTTP 200 with a `BetaClaudeTagDeletedBundleTarget` object, which confirms that the Bundle was detached. The shape looks like this:

```json
{
  "id": "id",
  "bundle_target_id": "bundle_target_id",
  "type": "bundle_target_deleted"
}
```

Lucas can use that JSON as his mock and assert on `type` and `bundle_target_id`, since `id` is deprecated. A second fixture should cover a repeated detach, which returns 404.